**Q: Baseline cost per task on the Claude API: where do I get it, and in what order should I try?**

Take the honest number that is cheapest to obtain. History comes first because it is free: compute the figure from Anthropic's usage and cost reports, or from the `usage` objects your application has already logged, rolled up per task. A baseline run comes second because it is paid: run the project's eval, or replay a representative sample of real requests if there is no eval, and roll up the tokens the same way. The paid route spends real API money, so in the `/claude-api cost-optimize` workflow it needs a stated expected cost and your approval first.